**Limited watch in Claude Code**

A limited watch is the reduced form of Claude's ongoing pull request work that a Claude Code session has when it doesn't get `/ship`'s commit and push, for example a session that uses a Claude API key or Amazon Bedrock. You open the pull request yourself and then type `/ship`. The watch that follows resolves conflicts and pushes fixes. It has no support for replies, resolving threads, re-runs, CI logs, optional Azure DevOps checks, or adding a reviewer or a bot.